`server.resources` in the server values file is where a Kubernetes deployment of self-hosted Claude Managed Agents is sized for dynamic workflows, the beta feature that runs agent-written scripts starting many agents. Under that key, set `requests.cpu` and `limits.memory`. If runs often approach 128 concurrent workflow agents (the limit per server with the default `scheduler.max_concurrent_turns`), the targets are 4 vCPUs and 8 GiB of memory, plus 1 GiB if you use the Files API.